A consultancy installs warehouse-inventory agents for four clients, each with its own self-hosted Claude Managed Agents server and none using the Claude API. The project lead is drafting an intake form and needs to know what to ask each client for so that the server can authenticate.

The answer follows from the `inference.provider` value that each server uses:

| Client's setup | `inference.provider` | Ask for |
| --- | --- | --- |
| Amazon Bedrock | `bedrock` | An AWS credential |
| Claude Models on Google Cloud (Google managed) | `vertex` | Google Application Default Credentials |
| Microsoft Foundry | `foundry` | A Foundry API key, or Microsoft Entra ID |
| A model gateway that the client runs | `gateway` | A key or token that the gateway accepts |

Only the Microsoft Foundry client has two kinds of credential to pick from. None of the four has to supply a Claude API key.